Phrases such as "join meeting ios", "start meeting ios", "ios default ui" and "ios custom ui" are declared as triggers for one skill in the partner-built Zoom plugin for Claude. The same `triggers` list also holds "meeting sdk ios", "zoom ios sdk" and "mobilertc ios", which brings the total to seven. They belong to `zoom-meeting-sdk-ios`, the skill for the Zoom Meeting SDK on iOS, whose front matter also carries this setting:

```yaml
user-invocable: false
```